# Decision guide for Claude Code admins: which December 2026 control fits?

Claude Code admins configure their organization through managed settings. Start from the goal.

**You want approved sites fetched without a prompt, while every other site still asks.** Use `permissions.webFetchAllowRulesSkipAsk`, added to managed settings in Claude Code 2.1.345 (December 10, 2026). Claude then fetches the sites you allow without asking, even when a rule makes it ask about all others.

**You want sandbox exclusions decided centrally.** The sandbox restricts the commands that Claude Code runs, and a command can be excluded from it. Version 2.1.345 added the managed setting `sandbox.allowManagedExcludedCommandsOnly`, which leaves that exclusion to admins alone.

**Your Linux machines need a particular `bwrap` or `socat`.** Set the managed `sandbox.bwrapPath` or `sandbox.socatPath`. Putting your copy first on `PATH` stopped working in 2.1.346 (December 11, 2026), a breaking change after which the Linux sandbox starts the system's versions regardless of `PATH` order.

**People reach models through Vertex AI or Foundry and sign in with gcloud or az.** Version 2.1.345 added two sign-in methods to `/login`: Workforce Identity for Vertex AI and Microsoft Entra ID for Foundry. The `/login` sign-in replaces gcloud or az. It is for organizations managed in Anthropic's Enterprise Admin Console.

| Goal | Control | Version |
|---|---|---|
| Skip prompts for allowed sites | `permissions.webFetchAllowRulesSkipAsk` | 2.1.345 |
| Admin-only sandbox exclusions | `sandbox.allowManagedExcludedCommandsOnly` | 2.1.345 |
| Non-system Linux sandbox programs | `sandbox.bwrapPath`, `sandbox.socatPath` | 2.1.346 |
| Cloud sign-in without gcloud or az | `/login` | 2.1.345 |